**Your own CA** is a certificate option for Claude Enterprise MCP tunnels in which you supply the certificate authority (CA). Its expiry date appears on the tunnel's page in claude.ai, and the CA has to be replaced more than 90 days before that date. The server certificate is tracked elsewhere: its date lives in your install, and you check that renewal runs there.